A shared helper in a translation agency's codebase adds the same beta value to every request that controls a desktop. A developer adding an agent for the agency's terminology editor wonders whether it is still needed, and whether one request can declare both tool versions she finds in the repository.

Computer use on the Claude API has two request forms, and the header follows the form:

- The computer toolset, `computer_toolset_20260801`, is the current form. It is GA and needs no beta header.
- The earlier tool, `computer_20251124`, needs the beta `computer-use-2025-11-24` and keeps working on the models and platforms that offer it.

The two can't share a request, so each request declares exactly one. The helper should add the beta only on the older path, and the new agent sends just this:

```json
"tools": [{"type": "computer_toolset_20260801"}]
```